The Marketing plugin for Claude adds a set of marketing skills at once. A skill is a repeatable set of steps written down for Claude, suited to work like a brand review or a performance report that follows the same steps each time. After the plugin is added, its skills work in any chat: type / followed by the skill's name, as in `/brand-review`. The plugin can also be customized so that its skills follow your team's process.